Having uploaded his hotel group's in-house certificate authority, Santiago looks for a place to send Anthropic the second certificate, the one for the server itself.

There is none. In MCP Tunnels (private beta), the server certificate is presented by the MCP Gateway during the inner TLS handshake and is not uploaded to Anthropic. When it comes from an organization's own PKI, it must:

- be within its validity period;
- be signed directly by a CA registered on the tunnel;
- carry an AuthorityKeyIdentifier matching that CA's SubjectKeyIdentifier;
- have a SAN DNS name matching `<route>.<tunnel-domain>`, where a wildcard `*.<tunnel-domain>` covers all routes;
- include `serverAuth` if an ExtendedKeyUsage extension is present;
- use RSA 2048-bit or larger, or ECDSA P-256 or larger, with a SHA-256 or stronger signature.

Santiago chooses the wildcard so one certificate covers every route.